**I'm fairly new to all this. A coworker said I can bring Claude into a problem right from Slack, and I assume that works in any channel as soon as I mention it. Have I got that right?**

Partly. The feature your coworker means is Claude Tag in Slack, and it does let you tag Claude into a problem and hand it work. Two things have to be in place first, though. A Claude organization Owner must set up Claude Tag, and the channel you are in must be one that Claude has been added to. When both conditions are met, the people in that channel can tag Claude and pass it a task. The feature is generally available on Team and Enterprise plans.